**Q: I'm new to privacy work and thought data subject requests were just "send me my data" or "delete my data." Is that all the compliance-check skill in Anthropic's Legal Productivity Plugin covers?**

A: No, those are two of eight types that the compliance-check skill lists. The full set is access (a copy of personal data), rectification (correction of inaccurate data), erasure or deletion (the "right to be forgotten"), restriction of processing, data portability (a structured, machine-readable format), objection to processing, opt-out of sale/sharing (under CCPA/CPRA), and limiting use of sensitive personal information (under CPRA). Identifying which type a request belongs to is the first step of the skill's intake process. The skill does not provide legal advice.